For a project on Google Cloud that needs Claude's pre-answer reasoning inside Managed Agents, the choice of offering matters. Plain Messages API requests with thinking are available for all models under either one. Thinking through Managed Agents is not listed for Claude Models on Google Cloud (Google managed). The offering that lists both APIs is Claude Models on Google Cloud (Anthropic managed).